Choosing the inference method, configuring MCP (Model Context Protocol) servers and plugins, and setting users and role-based access are all tasks that an admin of Claude Desktop on a third-party cloud can carry out on the web. Since Anthropic's beta announcement of September 8, 2026, the optional place to make those five kinds of settings is the Enterprise Admin Console.